Generic error handling in a subtitle-tooling company's Claude API agent treats every unfinished reply the same way: wait a moment and send it again. Logs show the same jobs being cut short on the second and third try.

Those responses end with `stop_reason: max_tokens`, meaning the output ran into the `max_tokens` cap on a single response. Such an ending should be recorded as a failure, not handled as a passing glitch. Retrying rarely helps. With the cap unchanged, most capped attempts fail again. With a higher cap, the company pays for the wasted first attempt on top of the new one.

The better fix comes before the first call: set `max_tokens` to 64,000 for agentic work, or 128,000 (the maximum) when a cut-off attempt is costly, and stream responses that large.